A site-reliability engineer for an online tutoring product has just regenerated the certificate and key for the proxy that her agents' sandboxes use. The product runs self-hosted Claude Managed Agents on Kubernetes, the new Secrets are applied, and she asks whether the renewal is finished.

A restart remains. The proxy is the egress gateway, `cma-egress`, and after its certificate authority and gateway key are recreated, both the servers and the gateway need restarting:

```bash
kubectl -n cma-server rollout restart deployment -l anthropic.com/role=server
kubectl -n cma rollout restart deployment/cma-egress
```

The two commands target different namespaces. The first selects the server deployments in `cma-server` by the label `anthropic.com/role=server`. The second names the gateway's deployment in `cma`. Renewal belongs in a window when no session runs.